Last month, Ingrid taught Claude her podcast show-notes routine by demonstrating it on screen. The format has since changed, and her co-host wants to use the same routine. She assumes that something made from a video is locked and has to be redone from scratch.

It isn't locked. A skill saved from a recording in Cowork appears in her skills list and works like any other skill in Claude. She can edit it, share it, and delete it on the same terms as a skill written by hand. So Ingrid can find the skill in her skills list, edit it to match the new format, and share it as she would any other skill. Recording a skill is available in Cowork in Claude for Mac on the Pro, Max, Ultra, and Team plans.